Dmitri is writing a small command-line tool in TypeScript for his game studio's scripting team. Its users should see short lines such as `Tool: Read` and a closing status, but the terminal fills with nested objects instead.

The TypeScript Claude Agent SDK marks each message from `query` with a `type` that he can test. When `message.type === "assistant"` and `message.message?.content` exists, he loops over `message.message.content`. A block where `"text" in block` holds carries Claude's reasoning in `block.text`. A block where `"name" in block` holds names the tool being called in `block.name`. When `message.type === "result"`, `message.subtype` is the final result.

```typescript
import { query } from "@anthropic-ai/claude-agent-sdk";

for await (const message of query({
  prompt: "Add docstrings to all functions in utils.py",
  options: { allowedTools: ["Read", "Glob"], permissionMode: "acceptEdits" }
})) {
  if (message.type === "assistant" && message.message?.content) {
    for (const block of message.message.content) {
      if ("text" in block) {
        console.log(block.text);
      } else if ("name" in block) {
        console.log(`Tool: ${block.name}`);
      }
    }
  } else if (message.type === "result") {
    console.log(`Done: ${message.subtype}`);
  }
}
```